**Generate secret** is the label on the **Request signing** button in Inference hooks (Claude Enterprise) while the organization has no signing secret, and clicking it creates the first one. Afterward the button reads **Rotate secret**. Rotation cuts over immediately: the new secret is revealed once, the old one can no longer be retrieved, and no request is ever signed with both, which leaves no overlap period. Your AI security server must still handle the switchover, because requests signed with the previous secret can arrive briefly after rotation.